A backend engineer estimates what her support bot costs by counting characters in the logs, and she wants real numbers for every turn.

The Claude API already reports them. Responses carry a `usage` block with token counts in `input_tokens`, `output_tokens`, `cache_creation_input_tokens` and `cache_read_input_tokens`. She can multiply each count by its per-million-token price and divide by 1,000,000. With Anthropic's Python SDK:

```python
def turn_cost(usage, in_price, out_price, write_price, read_price):
    m = 1_000_000
    return (
        (usage.input_tokens or 0) * in_price / m
        + (usage.cache_creation_input_tokens or 0) * write_price / m
        + (usage.cache_read_input_tokens or 0) * read_price / m
        + (usage.output_tokens or 0) * out_price / m
    )
```

The two cache fields count tokens written to and read from the prompt cache. Prices should be current ones for the model in use, since per-token rates are subject to change and the cache read price differs by model.